Sharing SSO, SCIM, and identity across several organizations does not require pooling their billing or API keys. One customer can operate many claude.ai and Claude Console organizations, staging and production among them, where each holds its own billing, members, projects, and API keys. The structure that allows this is the Claude Enterprise parent organization, to which all of those organizations are linked.